User profiles on the Claude API address a risk that falls on companies serving end customers, the customers who use Claude through the company's product or platform. Those customers' requests arrive under the company's organization. When no user profiles are in place, the usage of a single end customer can lead to a restriction or a ban that covers the entire organization sending the requests.